**Q: Where's the switch to make members verify devices for Claude Code remote access?**

It is in Organization settings > Capabilities > Remote sessions, and the setting is named Require trusted devices. An Owner of a Team or Enterprise organization is the person who turns it on. The setting enables Trusted Devices for Remote Control in Claude Code, so members must verify their device before they can view or steer local Claude Code sessions remotely. Anthropic announced the feature on June 25, 2026, as a beta. After the organization requires trusted devices, any member who has `DISABLE_TELEMETRY` or `DO_NOT_TRACK` set will need to unset it to use Remote Control.